**Q: Walk me through it. If I run the written-consent skill from the corporate-legal plugin in anthropics/claude-for-legal, what happens and what do I get at the end?**

After loading the practice profile, the skill has Claude identify the action and classify it as either routine or review-flag, the category for major one-off actions. A review-flag action brings up an outside counsel warning, and Claude asks for confirmation before proceeding. Next comes a search of the consents repository for the closest precedent. If there is no repository, the skill uses seed consents from `~/.claude/plugins/config/claude-for-legal/corporate-legal/CLAUDE.md`. The consent is then drafted in house format with that precedent as its base. You receive three things: the consent draft, a signatory checklist and review prompts.